`meeting:write:invite_links:admin` and `recording:delete:recording_file:admin` are two examples of Zoom Granular OAuth scopes given in the partner-built Zoom plugin's OAuth skill. The first one creates invite links for the account. The second deletes recording files account-wide. Both follow the Granular pattern of service, action, data claim and access level, and both end in the `admin` level.